**After "Introduction to Claude Tag": which next step fits your role?**

The last lesson of the Claude Academy course "Introduction to Claude Tag" is a review of team habits. It offers a checklist for use after the course, which checks one channel, habit by habit, for what the team already does with Claude. It also recommends further resources, sorted by who you are on the team.

**If you work with Claude in your team's channels in any role,** three resources are recommended for anyone:
- Tasks to try with Claude Tag in your workspace
- Best practices for working with Claude Tag
- The use cases by channel type

**If you lead the team,** the recommended next step is a separate course, "Building Effective Human-Agent Teams."

**If you set Claude Tag up for your team's channels,** two setup tasks are yours to look into. You can customize Claude Tag for the workspace, and you can connect your team's tools to it.

**Whatever your role,** the habit checklist is a shared job. The lesson's key takeaway is that habits for working with Claude belong to the team and not to any single person. The team should check them together and record the outcome in a place where Claude can read it. A team lead heading to the human-agent teams course and the person customizing Claude Tag for the workspace both still take part in that joint check, along with everyone else who works with Claude in the channel.